**Long PDF report via web fetch: will lowering `max_content_tokens` get me just the first part of it?**

It won't. In Claude's web fetch tool, `max_content_tokens` applies to text content, and a PDF is binary content, so the parameter has no effect on it. PDFs answer to different limits, the PDF page and size limits for a request. A fetched PDF that would push the request beyond them comes back as an error result:

```json
{
  "type": "web_fetch_tool_result",
  "tool_use_id": "srvtoolu_a93jad",
  "content": {
    "type": "web_fetch_tool_result_error",
    "error_code": "content_too_large"
  }
}
```

The Claude API still responds with a 200 status, and Claude receives the error and continues the turn. PDFs and images already in the conversation count toward those limits, so removing them can let the fetch succeed.